A translator in São Paulo reasons best in Portuguese, works with a client in Tokyo, and wants to know whether she can speak to Claude in either language without paying. As of the July 23, 2026 update, voice mode in the Claude apps offered many more languages on every plan, including the Free plan. Anthropic's list of available languages includes English, French, German, Hindi, Indonesian, Italian, Japanese, Korean, Portuguese (Brazilian), Spanish (Latin America) and Spanish (Spain). Both of her languages appear there, with Portuguese offered in its Brazilian variety. She can also switch mid-conversation. Voice mode does not detect her language automatically, so she must tell Claude out loud to switch from English or choose from the language picker in voice settings.